**Deciding whether to continue near the limit**

A tuning loop for a Claude-powered app might near its planned limit while the eval score keeps rising or a clear idea sits untested. Halting abruptly is not what `/claude-api hillclimb` does there. It states the situation and proposes extending, leaving the decision with the user. The loop ends when none of the metrics shows obvious room to improve, or it pauses to present the best variant so far and ask. This is what treating the budget as a guide rather than a wall means.